Marta maintains a C# WinForms scheduling tool for a chain of fitness studios and wants to add video classes to it. A colleague's C++ prototype called Zoom's video library without any extra project, so she asks why her app needs one.

The language of the library explains the difference. The Zoom Video SDK for Windows is native C++, shipped as `videosdk.dll`. A Win32 app written in C++ shares that language and uses the SDK directly, with no wrapper. A C# WinForms app requires a C++/CLI bridge to reach it.

In the Zoom plugin's UI Integration Guide for Zoom Video SDK Windows, that bridge is a C++/CLI class named `ZoomSDKManager`, placed between `MainForm.cs` and `videosdk.dll`. It hides native types behind `void*` members and exposes managed events that C# code can consume. Marta's plan needs that wrapper layer; her colleague's prototype did not.